**Q: What evaluation process is behind Replit Agent, and what is it supposed to achieve?**

Replit Agent is backed by an offline/online evaluation loop, which Michele Catasta, President & Head of AI at Replit, shared at Anthropic's Code with Claude event. According to the description of his session, the loop "turns weeks of engineering into compounding overnight gains." That wording is the session description's own claim about the loop's effect. Catasta presented the loop alongside ViBench, his team's public vibe-coding benchmark that scores whether a generated app works, in the session titled "Evaluating and improving Replit Agent at scale."